**I've been wiring MCP transports by hand since v1 of the TypeScript SDK. My understanding is that `StdioServerTransport` survives in v2. True? And what about HTTP?**

True. `StdioServerTransport` still works in v2 when imported from `@modelcontextprotocol/server/stdio`. The v2 form shown in the mcp-builder skill of Anthropic's anthropics/skills repository is shorter, though: `serveStdio(createServer)` replaces v1's `new StdioServerTransport()` plus `server.connect(transport)`. Here `createServer` is a factory function that returns a fresh `McpServer`.

HTTP gets no such allowance. In v1 you created a `StreamableHTTPServerTransport` per request and used `express.json()`. In v2 you combine `createMcpHandler(createServer)`, `createMcpExpressApp()` and `toNodeHandler()`. The skill's guide says not to use hand-wired `StreamableHTTPServerTransport` instances in a v2 server.